A dashboard in Honeycomb is called a board, and it can be designed with queries and SLOs. When a user of the Honeycomb plugin for Claude says "build a dashboard", "make a board" or "create a Honeycomb board", the wording matches the trigger phrases of the skill that designs the board and then creates it. That skill is `create-honeycomb-board`.